**Q: New to this. Once we point Claude for Excel at our OpenTelemetry collector, what does the data look like?**

It arrives as traces. With a custom collector configured, a Claude for M365 add-in (Excel, PowerPoint, Word, or Outlook) sends trace data for every user turn. Each turn produces a tree of spans, which are the individual units of work in a trace. The tree covers the prompt, the model calls, the tool executions, and context compaction. File uploads are separate: each uploaded file has a span of its own, outside the turn's tree. If your collector is delivered by an administrator-managed settings document, such as the one Claude for Government delivers, spans are sent only while the administrator has turned traces on.